**Q: How far does the Claude SDK tool runner get with the async tools flow? Even partial support would help me.**

It covers neither half of that flow. Async tools are the Messages API feature that lets Claude continue while a slow tool runs, and the feature includes a wait tool. When Claude calls the wait tool, the tool runner (beta) treats it like any unknown tool and replies with an error such as:

```
Error: Tool 'wait' not found
```

The other half is missing as well: a tool function under the runner can't return a result saying that the tool is still running. Claude therefore waits for each tool's result when the runner drives the loop. If you need async tools, write the loop by hand.